**I'm using the Zoom plugin for Claude to plan the customer side of a Cobrowse SDK integration. I figured I'd fetch the token first and set up the SDK afterwards. Is that the sequence it recommends?**

No, the recommended order puts the SDK first. The Zoom plugin is a partner-built Claude plugin in Anthropic's knowledge-work-plugins GitHub repository, made for planning, building, and debugging Zoom integrations. Its Cobrowse SDK skill includes a customer integration example, which says a customer-side integration should take three steps in this order:

1. Initialize the SDK.
2. Fetch a server-generated token.
3. Start a session.

The token request therefore sits in the middle, after SDK initialization and before the session starts. The example also specifies that the token is generated by a server, and the customer side's job is to fetch it.